**Was there a Code w/ Claude talk about using Claude Cowork against financial crime, and can I still watch it?**

Yes. Code w/ Claude 2026 included a session titled "Fighting financial crime with Claude Cowork." Its subject was leveraging Claude Cowork to optimize high-stakes workflows and to fight financial crime. If you missed it, the session's page on claude.com offers a recording through a "Watch recording" link. That page is at https://claude.com/code-with-claude/session/ldn-ext-fighting-financial-crime-with-claude-cowork, and the full title is the name to look for among the Code w/ Claude 2026 sessions.